Some failures when attaching a customer-owned bucket to a workspace need your Anthropic account team. One is an error saying that storage can't be attached for transcripts yet. Another is an `already_registered` check failing for `transcripts_storage`. By contrast, when that check fails for `safeguards_storage` on an Amazon S3 bucket, you follow the fix that applies when activation reports `already_registered`. All of these come from the Admin API's External Storage attach request, part of Enterprise Frontier Safeguards, which is in beta.